**The identity provider's role in a Claude Enterprise domain claim**

The identity provider (IdP) determines who can sign in to the Enterprise workspace after a Claude Enterprise domain claim, the process that migrates personal Claude accounts on a verified domain. Anyone missing from the IdP can't sign in to the workspace, and their personal account is deactivated at the 30-day deadline, which locks them out. The IT team has to add them to the IdP. Admins should add users who need access before enabling the claim and confirm that all affected users are in the IdP before the deadline.